In the same sandbox where `curl` reaches an allowed host, `gradle` can't download a single dependency. The developer, who works on an Android hiking app, has already confirmed that the repository's hostname is in `egress.allowed_hostnames` on the self-hosted Claude Managed Agents server.

The list isn't the cause. This deployment has the egress gateway on, a proxy named `cma-egress` that is then the sandboxes' only route to the internet. Sandboxes find the gateway through `HTTPS_PROXY` and related variables, so a program has to read those variables to get out.

Java tools such as Maven and Gradle don't read them, and so they reach nothing while the gateway is on. This is a limit of the gateway, and it applies to any program that ignores proxy variables. The gateway is off by default, but the server accepts environment variable credentials only with it on.